**Q: What filters can I use when listing jobs in a BigQuery project? I want only the running ones within a creation-time window.**

Use `jobs.list`, which the bigquery-api skill in Anthropic's claude-tag-plugins repository documents as `GET /projects/{p}/jobs`, with `{p}` as the project. For your case, set `stateFilter` to `running` and bound the window with `minCreationTime` and `maxCreationTime`. `stateFilter` also accepts `pending` and `done`.

The remaining parameters of this BigQuery REST method are `allUsers`, `maxResults`, `pageToken`, `parentJobId` and `projection`, which is either `minimal` or `full`. The `stateFilter` values are lowercase, unlike the uppercase `PENDING`, `RUNNING` and `DONE` that `jobs.get` returns in `status.state`.